A Foundry customer content with Claude Haiku 5.5, Claude Sonnet 5.5, Claude Sonnet 5.6 or Claude Opus 5.5 can keep thinking valid across an API-written summary under either hosting option. Those four are all that Microsoft Foundry (hosted on Azure) lists for the compaction and preserved thinking beta. Wanting any other of the Claude API's nine models, namely Claude Opus 5.6, Claude Fable 5.1 or 5.2, or Claude Mythos 5.1 or 5.2, points to Microsoft Foundry (hosted on Anthropic).